**Found a Claude model and effort combo that costs less than my current best. Does it win automatically?**

Being cheaper than the incumbent (the current passing configuration) only earns a cell a probe. It must still clear the quality floor that you registered before the search. A measured migration on a frontier-hard eval illustrates this: the mid tier at medium effort came in under the incumbent's cost and failed badly. Replayed on that eval, the model × effort walk stops at that point. It prunes the mid tier's high-effort cell without running it, since only cells projected under the incumbent's cost get probed. The real program ran that cell and paid real money to learn that it was priced above the incumbent.